Priyanka, a QA analyst, has only ever tested sales assistants on obviously failing customers. She wants practice with a wider spread of cases.

The Account Intelligence breakout in Anthropic's `anthropics/agent-sdk-workshop` repository, which builds a pre-renewal briefing agent, has four mock accounts with upcoming renewals, each a different archetype:

- A-2201 (Pelledryn Data Sciences) looks great on paper and renews in 30 days, but its interaction notes hold something worth finding.
- A-3340 (Azurite Clinical Networks) is obviously at risk, with declining usage and three support tickets in the last month.
- A-1908 (Glasswick Content Works) is a rock-solid, multi-year customer where the question is what to expand.
- A-4477 (Wireflint Data Systems) is new-ish, quiet and hard to read, with a small contract.

After running `./workshop breakout account-intelligence`, Priyanka can cover them all with one prompt: "Review all four accounts with upcoming renewals. Which needs attention first?"